A freelance consultant is training a new assistant to handle a client's email campaigns in GoHighLevel and wants a list of which jobs the tool is set up for. The Email Marketing for GoHighLevel plugin, listed in the Claude marketplace, includes seven skills, each a named capability for one kind of task:

- write-email-campaign drafts a newsletter, announcement or offer email.
- improve-email-subject improves subject lines and preview texts.
- schedule-email-campaign schedules or sends a campaign.
- check-email-results reads the results of a campaign in plain words.
- compare-email-campaigns compares two or more campaigns.
- manage-email-templates lists, saves or changes email templates.
- more-gohighlevel-tools reads or changes parts of GoHighLevel other than email campaigns.

Six of the seven concern email directly, and more-gohighlevel-tools is for requests that no other installed skill fits.